Reproducing the descriptor columns of the Binder Gauntlet back-tests reference panel takes different tools depending on the column. Structure columns, those calculated from a three-dimensional model, require a solvent-accessibility library and a model of the complex. Sequence columns, those calculated from the amino-acid sequence, are all covered by one file in the `binder-gauntlet` skill:

```
scripts/sequence_profile.py
```